**Sending three inputs to an MCP tool from a terminal**

A developer wants to ask a Python room booking MCP server for a six-person room on March 2, 2027 at 10 a.m. without opening a browser. The request has three inputs, a day, an hour and a head count, and the MCP Inspector takes them like this:

```bash
npx @modelcontextprotocol/inspector --cli python path/to/server.py \
  --method tools/call --tool-name find_available_rooms \
  --tool-arg day=2027-03-02 --tool-arg hour=10 --tool-arg people=6
```

Every input is written after a separate `--tool-arg`, the tool to run follows `--tool-name`, and the type of request is set by `--method tools/call`.